# Design note: what personal commands in Claude Code change

This note sorts several Claude Code commands by the thing each one touches, so that a team can tell new members what to expect.

**Account.** `/login` signs in to an Anthropic account, and `/logout` signs out from it.

**Model choice.** `/model [model]` has three scopes, depending on how it is used:

| Use | Effect |
|---|---|
| `/model <model>` in an interactive session | Switches the AI model and saves it as the default for new sessions |
| `/model`, then `s` on a picker row | Switches for the current session only |
| `/model <model>` in non-interactive mode (`-p`) | Takes the model argument without saving it as the default; requires v2.1.205 or later |

Someone who wants to try a model once should therefore open the picker and press `s`. For models that support it, the left/right arrows adjust the effort level, which is how much reasoning the model applies.

**Instructions and memory.** `/memory` does three jobs: it edits `CLAUDE.md` files, it enables or disables auto memory, and it shows auto memory entries.

**Reporting.** `/insights` generates an HTML report. The analysis draws on recent sessions on the current machine and describes which projects the person works in, how they use Claude Code, where things go wrong, and which features to try. The command is not available in cloud sessions, so the guidance for new members should say to run it on their own machine.